# Paginated List Results in the MCP Cache

The Model Context Protocol (MCP), in specification revision 2026-07-28, lets clients cache the results of list operations such as `tools/list`, `prompts/list` and `resources/list`. Servers attach two hints to each complete result. `ttlMs` is an integer number of milliseconds for which the client MAY consider the result fresh, and `cacheScope` states who may reuse it, either `"public"` or `"private"`.

A long list can arrive in several pages, each requested with a cursor. MCP treats every page as a cacheable response in its own right, which matches the way HTTP `Cache-Control` handles paginated resources. The unit of caching is the page, not the assembled list.

Freshness is therefore tracked page by page. Each page response carries its own `ttlMs`, and its clock starts when the client receives that particular page. The values do not have to match either. A server MAY vary `ttlMs` from page to page, for instance by giving the early pages of a stable list a long lifetime and the final page a short one.

Scope follows the opposite rule. A server MUST use one `cacheScope` for all pages of a given list request. If page one of a `tools/list` response is `"private"`, every later page of that request MUST be `"private"` too.

The choice of scope matters because `"public"` declares that the response holds no user-specific data and is safe to share. Servers MUST be aware that such a response may be shared between callers even when it came from an authenticated endpoint.